**First-day checklist: finding your way around a self-hosted Claude Managed Agents archive**

Access to self-hosted Claude Managed Agents comes through your Anthropic account team. Once you have extracted a release archive, work through these items before changing anything.

1. **Open the annotated example.** `cma-server.example.yaml` sits at the top of the archive and explains the common setting keys.

2. **Locate the live settings.** The server takes its settings from a single YAML file. With Docker Compose, that is `compose.config.yaml`, next to `docker-compose.yml`. With Kubernetes, it is the `server.config` value of the server Helm chart, which you edit in your values file.

3. **Keep credentials out of that YAML.** The server gets them from environment variables, or from the identity that your cloud attaches to the host.

4. **Learn the Compose edit loop.** After saving `compose.config.yaml`, run both commands from the directory that holds it:

   ```bash
   docker compose restart cma-server
   docker compose ps cma-server
   ```

   The second command must show `healthy`. The first one succeeds even when the server fails to start, so its success alone tells you nothing about the new settings.

5. **Read the startup log.** The server prints the settings you set and most defaults, each tagged with the origin of its value. A line such as `server.addr=0.0.0.0:8400 (file)` means that the listen address came from the settings file. Secrets appear as `***`.

6. **Know what a rejected setting can mean.** When Anthropic's self-hosted documentation shows a setting and your server refuses it, upgrade the server.